**Who signs off on the change**

Grace maintains an open-source charting library with a few volunteers. One contributor works with Claude Code and pastes its closing description of the changes into each pull request. The descriptions read well, and Grace notices the team has begun merging on the strength of them.

For who has the last word on Claude Code's work, Claude's summary of what it did is non-deterministic. It is the model's own account, and Claude decides what goes into it. The deterministic options are branch protection and a person who approves the merge, both of which are set up outside Claude's judgment.

Grace can keep the summaries as a starting point for reviewers. To make the final decision independent of them, she should turn on branch protection or require a maintainer to approve each merge.